Law school clinics send many short, repetitive messages, such as "your appointment is Tuesday at 2pm," "please bring your lease," or "we filed your answer." To spare students from retyping these each week, the "Claude for Law School Clinics" plugin (legal-clinic, in Anthropic's anthropics/claude-for-legal repository on GitHub) includes a template-based skill for them. That skill is named `client-letter`. It is limited to routine letters and is not meant for giving substantive advice.